**Manually targeting Zoom for Government from a web app**

Reaching Zoom for Government by manual configuration involves two hosts: `www.zoomgov.com` as the web endpoint and `source.zoomgov.com` for the library files. In the Zoom Meeting SDK for Web, both views set the first through `webEndpoint` at init. They differ on the second, as the zoom-meeting-sdk-web skill in the partner-built Zoom plugin shows. The embeddable Component View supplies one path ending in `/lib/av` as `assetPath`, and the full-page Client View supplies two arguments to `ZoomMtg.setZoomJSLib`.

```javascript
// Component View
await client.init({
  webEndpoint: 'www.zoomgov.com',
  assetPath: 'https://source.zoomgov.com/{VERSION}/lib/av',
  ...
});

// Client View
ZoomMtg.setZoomJSLib('https://source.zoomgov.com/{VERSION}/lib', '/av');
ZoomMtg.init({
  webEndpoint: 'www.zoomgov.com',
  ...
});
```